**Writing rules on `source.client` in Inference hooks**

`source.client` reports the kind of app behind an Inference hooks request (Claude Enterprise only), and rules on it must plan for three cases. The value can be `null` or absent for any app, including a mobile app, and for connection tests, scripts, and scheduled runs, so the AI security server needs a default policy. New values might appear, and an unrecognized one should be treated as `null`. A user can also control a session on their computer from a phone, in which case the value can be the computer's, such as `"cli"`.